A developer who learned Claude Managed Agents from guides about the Claude API should expect differences after moving to AWS's platform, and should check them before reusing any steps. Resource names on the SDK client, for instance, may not match what those guides show. The offering in question is run by AWS and billed by AWS, and it is still in beta: Claude Managed Agents on Amazon Bedrock.